**Q: I'm new to security. An N-day is a bug that's already been disclosed but hasn't been patched, right? And has Anthropic looked at whether AI speeds up attacks on those?**

That definition is correct: N-days are vulnerabilities that have been disclosed but remain unpatched. Anthropic studied this question in an article dated June 8, 2026, titled "Measuring LLMs' impact on N-day exploits." LLMs are large language models, and the article evaluated how much they can accelerate and automate N-day exploit development. The evaluation thus concerns both how much faster exploits for these known flaws can be built and how much of the work a model can automate.